**Handling unfamiliar values in a Linked billing status check**

Code or an agent checking a customer's link in Claude Platform OAuth's Linked billing (beta) may receive a value it has no case for from `GET /v1/user_profiles/{id}`. The link state should be recorded as unknown, neither linked nor unlinked, when `connection_status` comes back `null` or carries an unfamiliar `type`. The revocation reason has a different default: map it to `other` whenever `last_revoked_reason.type` is unrecognized.